The backend of a voice-note transcription cleaner calls only `claude-opus-5-6`. To configure its throttle, the developer downloads every organization limit and loops through them hunting for the relevant one. The Rate Limits API can do that filtering: pass any model ID or alias as the `model` query parameter on the organization endpoint, and only the entry containing that model comes back. In the Python SDK, with an Admin API key in `ANTHROPIC_API_KEY`:

```python
client = anthropic.Anthropic()

rate_limits = client.organization.rate_limits.list(model="claude-opus-5-6")

for entry in rate_limits:
    for limit in entry.limits:
        print(f"{limit.type}: {limit.value}")
```

The returned entry is a rate limit group, a set of limits that several model versions can share. Its `models` field lists every model ID and alias counting against those values, so the developer can also see what else draws on the same allowance as Claude Opus 5.6.